One data engineer's memory-hungry test run took down three unrelated Claude Code tasks, and Priya, who administers the system, wants it never to happen again. All four sessions were on a single runner at `--capacity 4` in a Claude Code self-hosted environment (public beta, Team and Enterprise plans).

With `--capacity`, the cap on a runner's concurrent sessions, set above one, the sessions share one memory limit. Once they reach it, the kernel doesn't pick processes to kill by session, so one session's usage can end the others.

The fix is to run each runner at `--capacity 1` under its own memory limit, set to one session's memory; the suggested starting amount is 4 GiB. When a container or systemd unit reaches its limit, the kernel kills processes only inside it, so the damage stays with the session that ran out.